**Per-message effort: platform availability**

Per-message effort lets a system message change Claude's effort level during a conversation. Its status is beta on every platform that offers it:

- Claude API
- Amazon Bedrock
- Amazon Bedrock (bedrock-runtime)
- Claude Platform on AWS
- Claude Models on Google Cloud (Anthropic managed)
- Claude Models on Google Cloud (Google managed)
- Microsoft Foundry

The supported models differ from one platform to another.